**Stopping access under workload authorization grants**

Workload authorization grants (beta) in self-hosted Claude Managed Agents have a four-step procedure for stopping an agent's access to an MCP server:

1. Remove the MCP server's entries and toolsets from the agent and from each subagent that any of its versions lists.
2. Have the authorization server refuse the agent and those subagents, and revoke their tokens.
3. Restart your servers.
4. Revoke any other vault credential for that MCP server where it was issued.